**Support reply: "I sent an interrupt and my agent kept running"**

Thank you for the logs from your Claude Managed Agents (beta) session. Your request is well formed, and what you saw is expected behavior. This is the Python call you sent while the agent was running a long test command:

```python
client.beta.sessions.events.send(
    session.id,
    events=[
        {"type": "user.interrupt"},
        {
            "type": "user.message",
            "content": [{"type": "text", "text": "Skip the test suite and update the README."}],
        },
    ],
)
```

Pairing the two events is the right way to redirect a busy agent. `user.interrupt` stops the current work, and once the interrupted turn has ended, the `user.message` behind it opens the agent's next turn.

Your code treated the return of `send` as proof that the agent had halted. The call actually comes back as soon as the events are queued. The agent applies the interrupt afterward, and in the meantime the session status remains `running`. You can see the same gap on the interrupt event: its `processed_at` timestamp, which is set when an event finishes processing, is still `None` in Python (`null` in JSON). Your Java service would read this field as `processedAt`, as PHP does, while C# and Go call it `ProcessedAt`.

You also asked why yesterday's interrupt seemed instant. The delay depends on what the agent is busy with. If a model response is being generated, it stops immediately. If tool calls are running, as your test command was, applying the interrupt can take longer.

Since you plan to use async tools, one more behavior matters. In such a session the agent writes scripts and calls its tools from them. An interrupt also ends any unfinished scripts on the threads it reaches, and the calls belonging to those scripts are closed.